Three teams at a retailer on Claude Enterprise each run their own job against the company's plugin records. One fetches individual plugins, another makes other read calls, and a third sends validation requests. Tomasz, who owns the first job, assumed that his job had its own allowance and planned for 300 lookups a minute.

The allowance is shared. The Get Plugin endpoint of the Claude Plugins API, `GET /v1/organizations/plugins/{plugin_id}`, is limited to 300 requests per minute for the organization the key was created in. If a key has no organization of its own, the limit is counted for the parent organization. All Plugins API `GET` and validation requests draw on those same 300.

Tomasz agrees a split with the other teams, 100 requests a minute each. The Plugins API itself is unavailable to Claude Platform (Claude Console) organizations and to organizations with HIPAA readiness enabled.